**Midnight UTC is a busy window on our cluster. What schedules the MCP tunnel's certificate job in the Anthropic Helm chart, and how early does it renew?**

Two values control it. `serverCert.cronSchedule` sets when the daily job runs, with a default of `0 0 * * *` UTC. `serverCert.renewBefore` sets how close to expiry the server certificate must be before the job acts, with a default of 30 days. Outside that window, the run is a no-op.

The CronJob takes the Helm `fullname` plus the suffix `-cert-renew` as its name, and it executes `setup renew-cert`. It exists only with programmatic access, meaning the setup component authenticates through Workload Identity Federation; manually provisioned tunnels don't get one. You still need to monitor expiry yourself. MCP tunnels on Claude Platform are in research preview.